A meetup organizer is planning a live demo in which Claude controls a Minecraft character. She wants people in the room to be able to walk around the same world while it happens, and she needs to know which piece connects a language model to the game.

The Layer 1 bot server of the Agent Battle ("Claude Plays Minecraft") workshop, in the anthropics/cwc-workshops repository, is that piece. It is a mineflayer bot connected to a vanilla Minecraft server. It exposes what its README calls an HTTP seam, two endpoints that a Claude tool-use loop is meant to drive: `GET /state` returns a snapshot of the bot's situation, and `POST /action` tells the bot to do something. The bot server is open-source so that audience members can join the same server during demos. The workshop is a demo that is not maintained, and it is not an official Minecraft event.